**`deny` on a custom tool call: run a reduced version, override it, or ignore it? (Managed Agents)**

Skip it. When a custom tool call in Claude Managed Agents (beta) has `evaluated_permission` set to `deny`, your application executes nothing for that call. The agent isn't left guessing, because it receives a tool result saying the call was denied.

Overriding is not an option either. A `user.tool_confirmation` event is accepted only for calls evaluated as `ask`; sending one for any other call gets a 400 error, including calls that the server denied under the `auto` policy. Since custom tools run in your own code, that code has to check the value, or it can end up running a denied call.